**Short answers in the ip-legal cold-start interview**

The cold-start-interview skill of Anthropic's claude-for-legal ip-legal plugin permits Claude a single follow-up when a user answers briefly. Its example concerns enforcement posture: "aggressive — does that mean C&D on first sighting, or after a brief outreach?" where C&D means a cease-and-desist letter. Past that one follow-up, Claude is told not to drill. The skill's reasoning is that the question can always be raised later, when it comes up in a real review.